**Q: I've built a few MCP servers and always return plain text plus structured data from a tool. Does that match what mcp-builder recommends, and what else does it ask of the implementation?**

Yes, with a condition attached. Anthropic's mcp-builder skill, a guide to building MCP (Model Context Protocol) servers, says to return both text content and structured data when using modern SDKs.

It lists three other points for each tool's implementation. I/O operations should use async/await. Errors should be handled properly with actionable messages, which the skill describes as messages that guide agents toward solutions with specific suggestions and next steps. Pagination should be supported where applicable. All four points appear in Phase 2 (Implementation) of the skill's workflow.